A customer who asks for "recording" may in some cases mean something else: "I want media output". This observation is paired with a second one, that a session built on the Zoom Video SDK follows a lifecycle different from that of a Zoom Meeting. Both claims are made in "Cloud Recording (Video SDK vs Meetings)", a note in the partner-built Zoom plugin, which helps Claude plan, build and debug Zoom integrations.